An operations engineer leaves an unattended Claude Code job running overnight, configured to keep retrying through errors. One morning the job is still waiting: the organization had hit its spend limit hours earlier, and nothing had failed to alert him.

The setting involved is persistent retry mode, controlled by `CLAUDE_CODE_RETRY_WATCHDOG`. Before Claude Code 2.1.239, this mode waited indefinitely for a reset when it met such an error. Version 2.1.239, released August 21, 2026, changed it to fail immediately in two cases: organization spend-limit errors and out-of-credits errors.

On that version or later, his job stops as soon as either error arrives, so he sees a failure and not a hang. He can confirm the version installed on the machine with `claude --version`.